**Q: Which tools does the Common Room account-research skill call to pull account data, and in what order?**

Two tools, in sequence. The account-research skill in the partner-built Common Room plugin first has Claude call `commonroom_get_catalog` to learn which Organization properties this particular workspace has. An Organization is the record for the company being researched. Claude then calls `commonroom_list_objects`, requesting only the `properties` that the question needs. A narrow question therefore gets a narrow request: "What does RoomieAI say about them?" asks for `researchResults` alone. A full account overview requests the whole set of properties, along with the separate queries for contacts and for recent activity.